**Looking for `--dangerously-skip-permissions` in the Desktop app**

People who pass `--dangerously-skip-permissions` to the Claude Code CLI will find its counterpart among the permission modes of Claude Desktop's Code tab. For members of Team and Enterprise plans, the organization's policy decides whether it can be used. Pro, Max, and Ultra subscribers turn it on themselves by opening **Settings > Code** or **Settings > Claude Code** and enabling "Allow bypass permissions mode". The mode is called Bypass permissions.